**Why transcript keys come back reordered from Postgres**

A transcript entry loaded from Postgres can show its object keys in a different order than the one it was written in: sorted by length with the shortest first, then by byte order. The cause is the column type. The Claude Agent SDK for Python's reference adapter `PostgresSessionStore`, example code to copy into a project rather than a packaged production component, stores every entry as `jsonb`, and `jsonb` reorders object keys on read-back. The SDK's `SessionStore` contract, which session storage adapters implement, explicitly permits this reordering.